The Claude Python and TypeScript SDKs handle schema constraints that structured outputs do not support, such as `minimum` or `maxLength`. They remove those constraints from the schema sent to the API and validate them client-side, automatically. This handling applies to Pydantic models in Python and Zod schemas in TypeScript. A raw schema placed in `output_config` gets no such treatment and is sent unchanged.